Coinversa Pulse, according to its Claude marketplace listing, spans both crypto and non-crypto markets. On the crypto side it covers Bitcoin, Ethereum, Solana and hundreds of crypto markets. Beyond crypto it covers stocks, with the S&P 500, Tesla, Nvidia and Apple named, along with gold and oil. All of these are markets as traded on Hyperliquid, which is where the plugin's data comes from.